**Self-test: true or false on the Claude Rate Limits API**

Each statement concerns Claude Platform's Rate Limits API, an Admin API feature with one list endpoint for organization limits and one for workspace limits.

**1. An empty result for `group_type=files` shows that the value was mistyped.**
False. `files` is valid, as are `token_count`, `skills`, `model_group`, `batch` and `web_search`. The first three come back with empty `data` because the list endpoints omit limits for the Files API, Token Counting API and Skills API.

**2. A group missing from a default workspace listing is unlimited for that workspace.**
False. The default listing shows overrides only, so the group inherits the organization's limit. Query the organization endpoint or add `include_inherited=true` to see the value.

**3. With `include_inherited=true`, a group can still be absent.**
True, for two reasons only. Either the group doesn't apply to the workspace, or the organization has no limit set for it.

**4. An alias such as `claude-sonnet-4-5` may be listed under several model groups.**
False. A model string that you pass to the Messages API is found in exactly one `model_group` entry. The `models` list holds undated aliases and dated IDs such as `claude-sonnet-4-5-20250929`, restricted to models that your organization can access.

**5. Every organization can set `fast_otpm` on a workspace.**
False. The fast mode types `fast_otpm` (output tokens per minute) and `fast_itpmca` (cache-aware input tokens per minute) are accepted on a `model_group` where the list endpoints show them for that organization.

**6. An administrator can raise the organization's own limits through this API.**
False. Updates reach workspace overrides only, and higher organization limits require a separate request. Setting workspace limits is also unavailable on Claude Platform on AWS.